A technical writer finishes reviewing a setup guide: he accepted five suggested changes, turned down three, left a note on one he has not decided, and never touched the rest. He wonders what will be in the text he pastes back into Claude. In the document-critique template of the playground plugin, from Anthropic's claude-plugins-official GitHub repository, the prompt output at the bottom of the page is generated only from approved suggestions and user comments, so that it includes only actionable items. It has three groups. Approved Improvements holds his five accepted changes. Additional Feedback holds non-approved items that have comments, such as the undecided one with his note. Rejected items are listed for context only. A copy button takes the prompt and shows "Copied!" as feedback.